A financial analyst received a tidy competitor overview from Claude, then realized she had no quick way to tell which statements rested on documents and which were educated guesses.

The fix comes at the start, when writing the request to Claude Tag. After deciding what success looks like, she asks herself how she will know whether Claude got it right, and builds that check into the message. Three approaches are available: give Claude a rubric describing a good result, ask it to link its sources, or ask it to keep what it verified apart from what it inferred. They can be combined:

```
@Claude update the competitor overview. Link a source for each figure, and list what you verified separately from what you inferred.
```